# Three questions about IAM roles and Managed Agents

These answers cover Claude Managed Agents (beta) on Claude Models on Google Cloud (Anthropic managed).

**Can an IAM role be used to confine a service to one workspace?**

No. A Google Cloud IAM role takes effect across every workspace that the Google Cloud project contains. A service with a role in a project of five workspaces has that role in all five.

**What keeps a high-trust vault apart from a low-trust workload, then?**

A project boundary does. A vault stores the credentials that agents use. Because roles are project-wide, vaults and workloads whose trust levels differ belong in different Google Cloud projects. An agent that updates billing records and an agent that summarizes public webpages, for instance, would each get a project of their own, with their vaults divided the same way.

**If an agent misbehaves, is revoking Google Cloud access enough to stop it?**

It is not. The agent carries on, and it has to be stopped through Managed Agents. Start by sending a `user.interrupt` event on its own. For an agent that a scheduled deployment starts, pause the deployment, or archive it to end the schedule permanently. Any key that may have been exposed should be rotated at its issuing service. Open workflow runs outlast an interrupt, so send a `user.message` telling the agent to stop them. Once the session reports `idle`, archive it to retain the history, or delete it when the history is no longer needed. Neither operation is possible while the session is running. The interrupt does not roll back actions that the agent completed or data that it sent earlier.